Fatima maintains her team's Claude Code plugins and gave a test run only a few tools. She wants to know whether the plugin itself let Claude make calls that those permissions wouldn't have allowed.

With `claude plugin eval`, a mod in the plugin can allow a call that goes beyond a grant, unless Claude Code's built-in guard blocks it. The JSON result (`aggregate-result.json` or the `--json` output) reports such calls in `cases[].arms.with[].pluginHookApprovals`. This field requires Claude Code v2.1.327 or later, so Fatima checks `claude --version` first.

The field is present on a with-plugin run when that run recorded calls that a mod allowed beyond the run's own permission check. It has two parts:

- `approved` names the tool for each of those calls that ran.
- `refused` names the tool for each one that the run recorded as refused.